**Q: People outside engineering at my company have started building their own apps. How does Anthropic handle that internally?**

Anthropic steers them at the moment a pull request (PR) comes up. In his July 21, 2026 article on securing the company's software development lifecycle, Deputy CISO Jason Clinton says that nudges at PR time push internal, non-technical teams toward hosting their app on Anthropic's low-code app-hosting platform. The purpose is to avoid shadow IT, which he describes as a problem that had traditionally plagued security teams. These nudges are among the measures that Clinton lists for the Code stage of the lifecycle.